A product engineer on call sees checkout errors climb right after a feature flag was raised, and he wants a suggestion precise enough to act on at 2 a.m. In Anthropic's On-Call Kit, the deploy-rollout triage reference says that when the proposed fix is to ramp a flag back down, Claude's proposal is a plan, not an action, and a human executes it. The plan states the current %, the target %, the step size, the hold time per step, the one metric to watch at each hold, and an abort criterion. The reference's example criterion is: "checkout error rate not back under 2% within 10 min of the first step → stop and page the owner". With those six items in front of him, the engineer performs each step himself and knows in advance when to stop.